`autoMemoryEnabled` is the Claude Code setting that turns the auto memory feature off or on. Its neighbor `autoMemoryDirectory` stores auto memory in a directory that you choose. The scope for both keys is any settings file, which covers `~/.claude/settings.json`, `.claude/settings.json`, `.claude/settings.local.json` and the managed settings your organization deploys.